`MAX_TOOL_TURNS` is a constant in the Rust MCP (Model Context Protocol) client tutorial, docs version 2026-07-28, and its value is 10. It bounds how many rounds of tool calls one query may take while the client passes requests between the model `claude-haiku-5-5` and the tools of an MCP server. The limit applies per query.

```rust
const MAX_TOOL_TURNS: usize = 10;
```